When an application still runs on the Fable model released on September 1, 2026, its requests keep working, because that model remains available. Anthropic nonetheless recommends considering a move to Claude Fable 5.2, which is the current Fable model. The older release is Claude Fable 5.1, whose Claude API model ID is `claude-fable-5-1` and whose lifecycle status on Claude Platform is "Active (legacy)".